**Getting a Claude-generated file onto disk**

*Claude created a file and I have its ID. How do I pull it down and save it locally in Rust?*

The Anthropic Rust SDK does this in two awaited steps through the Files API. `client.files().download(file_id)` fetches the file that Claude created, and `save_to(path)` on the result writes it out:

```rust
client.files().download(file_id).await?.save_to(path).await?;
```

In this line, `file_id` identifies the file and `path` is the location where you want it stored. Both calls are async, which is why `.await?` appears twice. Be aware that `save_to` overwrites `path`, so decide on the destination in your own code instead of taking it from the file's own name.